**Q: After I resume a paused Cowork project, do my undelivered messages all reach Claude?**

A message that you sent from the project's page goes to Claude when you choose **Resume**. For any other message that Claude didn't get, the project tells you about it so that you can send it again. That message also affects reminders in its thread. Until you send it again, delete it, or write something else, reminders that Claude had already set for itself in that thread wait. A reminder that you asked for waits a day. Pausing is available when your organization deploys Claude Desktop with its own model provider and has turned on the project coordinator.